Adopting dreams in Claude Managed Agents is recommended as a gradual process. A dream (research preview) reads a memory store and past sessions and writes a separate, reorganized store. Begin with a small batch of sessions, review the curation quality of the output, and scale up once it is satisfactory. The reason is cost, which rises roughly linearly with the number and length of input sessions.